A 400 error on a retry doesn't have to end the user's request. Picture a Claude model refusing, the application retrying on a second model with the refusal's credit token, and the Claude API rejecting that call with a 400. The next move is a simpler retry, which keeps an answer within reach. This path is the less common one, because most tokens are redeemed on the first try. It belongs to fallback credit, the Claude Platform beta enabled with `fallback-credit-2026-07-01`.